Hundreds of throwaway agent jobs pile up each week from the automated tests of a crossword-generator app. Nobody will read them again, and the developer wants them gone entirely instead of closed and kept.

Claude Managed Agents (beta) has two ways to finish with a session. Archiving stops new events and keeps the history. Deleting is permanent: it removes the session's record, its events, and its associated sandbox. Test teardown calls for the second, in Python:

```python
client.beta.sessions.delete(session.id)
```

A test that fails mid-task can leave its session `running`, and a `running` session can't be deleted. Teardown should send a `user.interrupt` event by itself, wait until the status is `idle`, and then delete. With a workflow run open, deleting might return a 400 error even when the session is `idle`, so runs should be stopped or finished first. Files the session produced are deleted with it.